# Code review: an Entra ID entry in `managedMcpServers`

The change adds a remote MCP server to Claude Desktop on 3P with the team's own Entra OAuth client (Bring your own client). These are the submitted settings under review:

```json
"oauth": {
  "clientId": "<client-id>",
  "tenantId": "<tenant-id>",
  "omitResource": true,
  "scope": "<scope>",
  "callbackHost": "localhost",
  "callbackPort": 8765
},
"headers": { "X-Tenant": "acme", "X-Api-Key": "<secret>" },
"headersHelper": "/opt/acme/mcp-headers",
"headersHelperArgs": ["--token", "<secret>"]
```

**`scope` is too short.** With `omitResource` on, no OAuth `resource` parameter is sent, and the scope is the only thing that says which API the token is for. For Entra ID, spell it out as `api://<app-id>/<scope>`, and verify that the app ID belongs to this server's app.

**`callbackHost` needs a reason.** The allowed values are `127.0.0.1` and `localhost`. Keep `localhost` only if the redirect URI registered at the identity provider specifies it.

**Remove `callbackPort`.** It is meant for providers that demand an exact-match redirect port. Entra accepts any port.

**Move `X-Api-Key` out of `headers`.** That object carries static routing and tenant headers, sent only to the server's own origin. `X-Tenant` belongs there, but credentials come from the headers helper script, the executable that `headersHelper` names.

**Take the secret out of `headersHelperArgs`.** Arguments are visible in the app log and to other processes on the device. The array is passed to the script in order, one argument per entry, and no argument may be empty or contain a double quote, a percent sign or a control character. Leaving it unset runs the script with no arguments.

Revised:

```json
"oauth": {
  "clientId": "<client-id>",
  "tenantId": "<tenant-id>",
  "omitResource": true,
  "scope": "api://<app-id>/<scope>"
},
"headers": { "X-Tenant": "acme" },
"headersHelper": "/opt/acme/mcp-headers"
```